The Getty Images MCP server, which connects Claude to the Getty Images library, lets users review licensing before they commit to a file. According to its Claude marketplace listing, it shows the usage rights and restrictions for any image or video directly in the conversation. The listing gives the purpose as knowing what is cleared to use before downloading.